**Unneeded beta headers on Claude Opus 5.6**

Beta headers that Claude Opus 5.6 doesn't need should come out of your Messages API requests when you migrate from Claude Opus 4.7, Opus 4.6, Opus 4.5 or Opus 4.1. The step targets only the headers that the new model has no need for, so it isn't an instruction to strip every beta header. Claude Opus 4.8, Opus 5, Opus 5.5 and the Sonnet starting models don't have this step listed.